**Which image runs MCP tunnel setup in Claude Enterprise**

Looking through the components of Claude Enterprise MCP tunnel release 3.0.0, you will find a Helm chart, a tunnel client image and a proxy image, with no separate entry for setup. The setup component, which can create a certificate authority for the tunnel, runs from the image that also provides the proxy. That image is named `tunnel-gateway`.